A product counsel at a travel booking company is still waiting for IT to approve access to her team's ticketing system and chat workspace. She wants to begin reviewing launches with an AI plugin today and asks whether she has to wait.

She doesn't. The product-legal plugin from Anthropic's anthropics/claude-for-legal repository can work with three kinds of connector: a launch tracker (Jira, Linear, Asana), document storage (Google Drive, SharePoint) and Slack. Its cold-start-interview skill tells users, "You don't need all of these. Core features work with file access alone." Features that lack their connector fall back to a manual alternative instead of failing silently. Without Jira, for example, she pastes PRDs (product requirements documents) and review docs directly. During setup the plugin checks her connectors and reports each missing one with its fallback and how to connect it.